A demo for the board of a public-radio station is tomorrow, and the console page that should flag dangerous agent sessions isn't there. On a self-hosted Managed Agents server that page belongs to risk detection, and seven kinds of cause can hide it:

1. The server uses your own authorization service.
2. It is set up for several tenants, or to reject calls with no workspace.
3. Its release doesn't include risk detection.
4. `risk_detection.serve` is `false`.
5. The database migration hasn't been applied.
6. The servers' database role lacks privileges on the new tables.
7. A proxy doesn't pass `/cma-server/console/features` with the caller's `Authorization` header.

Risk detection is simply off under the first two. The others have fixes: upgrade, remove the setting, run the migration again, grant the privileges, or correct every proxy. Search the server log before restarting.